**Q: Can I get usage for just one Claude model, or do I have to download everything and filter it myself?**

You can filter on the server. The Messages Usage API, part of Anthropic's Admin API, lives at `usage_report/messages` under `https://api.anthropic.com/v1/organizations` and accepts a query parameter named `models[]`. It is an array parameter, so the brackets belong to the name and the value is a list of model IDs. The call needs an Admin API key from the Claude Console, which starts with `sk-ant-admin`. This Python request returns daily usage for `claude-sonnet-5-5` only, where `start` and `end` are UTC datetimes:

```python
import os, requests

headers = {"anthropic-version": "2023-06-01",
           "x-api-key": os.getenv("ANTHROPIC_ADMIN_API_KEY")}
params = {
    "starting_at": start.strftime("%Y-%m-%dT%H:%M:%SZ"),
    "ending_at": end.strftime("%Y-%m-%dT%H:%M:%SZ"),
    "models[]": ["claude-sonnet-5-5"],
    "bucket_width": "1d",
}
usage = requests.get(
    "https://api.anthropic.com/v1/organizations/usage_report/messages",
    headers=headers, params=params, timeout=30,
).json()
```